**Is Claude Code's PowerShell tool Windows-only? I write PowerShell scripts on a Mac.**

No, it works beyond Windows. On macOS, Linux, and WSL you opt in by setting `CLAUDE_CODE_USE_POWERSHELL_TOOL` to `1`. The tool depends on the `pwsh` executable, which has to be reachable on your `PATH`, so confirm that before launching:

```bash
export CLAUDE_CODE_USE_POWERSHELL_TOOL=1
claude
```

Windows behaves differently. On a Windows machine that doesn't have Git Bash, Claude Code switches the PowerShell tool on automatically and you don't need the variable. With Git Bash installed, the default depends on the account or provider you use.